**Q: We're pinned to an old Claude SDK until next quarter, but I need dynamic workflows on a Managed Agents agent now. A teammate says a quick cast is the standard trick. Is it?**

It isn't. With Claude Managed Agents (beta), avoid casting the `multiagent_20261001` block or the `workflow_run.*` events, and avoid silencing the type checker, to make an older SDK accept them.

The first choice is an upgrade. The release that adds dynamic workflows has types for the block (`BetaManagedAgentsMultiagent20261001Params` in Python and TypeScript) and for every one of those events; Python needs 1.13.0 or later.

Since your pin rules that out for now, build the request via cURL or the `ant` CLI and leave a note to upgrade. The same fallback applies when no SDK release has the types yet.